**`OTEL_RESOURCE_INCLUDE_HOST=1` versus a custom attribute for Desktop SSH sessions**

`OTEL_RESOURCE_INCLUDE_HOST=1` is one of two ways to make Claude Code telemetry show which remote machine a Claude Desktop SSH session ran on. It puts `host.name` in the OpenTelemetry resource block only, so the name doesn't appear on metric datapoints. The other way is to name each machine in a custom attribute through `OTEL_RESOURCE_ATTRIBUTES`, which is the one to choose when datapoints need to carry the machine name.